A consultant named Aiko supports two clients that both export Cowork activity to OpenTelemetry collectors. At the first, changing the admin checkboxes altered what laptops sent. At the second, she needs to know whether the same approach works, because that client runs Cowork on a third-party deployment.

Cowork monitoring, available for Team and Enterprise plans, has two content settings: the organization's **Content capture** checkboxes in **Organization settings > Data and privacy**, and `otlpContentCapture`, a managed configuration key deployed to each device. A Cowork session that runs on the user's computer follows both, which matches the first client. A session on a third-party deployment follows only the key. For the second client, Aiko deploys `otlpContentCapture` with the device management tool and restarts Claude Desktop so it takes effect.